**Approval page cap field for a live Linked billing app**

The spend cap field on a live Linked billing app's approval page, labeled as a monthly spend limit, is optional and begins blank. A customer who fills it in faces no practical maximum. This differs from an app in testing, in review, or not approved, where a cap is required and can't exceed $50 USD. The cap restricts what the app can bill that customer per month in the Claude Platform OAuth beta.